**Q: We'd like to tag each Claude API user profile with our own labels, maybe twenty of them, plus the customer's name. Is there room for that?**

Twenty labels is too many. The `metadata` field of a user profile holds arbitrary key-value pairs, with a maximum of 16 pairs, keys up to 64 characters and values up to 512 characters. When you create the profile with `POST /v1/user_profiles`, the values must be non-empty strings.

The customer's name has its own field, so it need not use a metadata slot. `name` is the real-world name of the company or individual that the profile represents. For a profile with `access_type` `passthrough`, meaning a company that your platform resells Claude access to, it is that company's name. The response shows `name` as `null` until your platform supplies one.

```json
"metadata": {"plan": "team"},
"name": "Example User"
```